**Artifact types > Design and Artifact types > Slides (beta)**

**Artifact types > Design** and **Artifact types > Slides** are beta settings on the Claude for Government **Config** page. Design lets members ask Claude for a design, such as a mockup, poster, or web page, and edit it with Claude. Slides does the same for a slide deck. Both are off by default and apply to Claude Desktop 6.6395.0 or later. While one is off, members cannot start new items of that type, but turning it off does not delete the ones they have.